**What exactly should my MCP server do when Claude calls an account-only tool without a token? I use stateful sessions, if that matters.**

For lazy authentication, when a request is a `tools/call` for a protected tool (one that needs the user's account) and has no valid bearer token, do the following in your HTTP handler:

1. Send HTTP status `401`.
2. Include a `WWW-Authenticate: Bearer` header, with its `resource_metadata` parameter pointing to your protected resource metadata document, the JSON file that names your MCP endpoint and the authorization server issuing its tokens.
3. If you like, add a `scope` parameter with the minimum scopes those tools need.
4. Return without calling the MCP SDK.

Stateful Streamable HTTP sessions don't change any of this. The check still belongs ahead of `transport.handleRequest`.